The `completed` outcome of a Claude Managed Agents workflow run (beta) does not mean that every agent succeeded. When one of the run's agents fails, the server usually runs it once more, on a new thread, while the other agents keep working. If it fails again, the workflow program can handle the failure or let it end the run. A run whose program handled a failure can still end `completed`, so tell the agent that the session runs to report what failed.